**Reference sheet: pinned environment variables in Claude Code's sec-default mod**

At the `env.set` event, sec-default, the security mod built into Claude Code for organizations, treats some variables as pinned. When a `user`-tier caller (a plugin a person installed) sets or unsets a pinned variable, it is refused by name. A built-in's write to one continues past the user tier. Any variable that is not pinned is a person's plugin's to set.

| Group | Pinned when | Variables |
| --- | --- | --- |
| Managed `env` | Managed settings set it | That variable, its name in any case |
| Launcher | Managed settings name one with `processWrapper` | `CLAUDE_CODE_PROCESS_WRAPPER` |
| Policy and sign-in location, tier composition | Always, every build | `CLAUDE_CODE_MANAGED_SETTINGS_PATH`, `CLAUDE_CODE_REMOTE_SETTINGS_PATH`, `CLAUDE_CODE_MOCK_REMOTE_SETTINGS`, `CLAUDE_CODE_DISABLE_ADMIN_ENV_UNION`, `CLAUDE_CONFIG_DIR`, `CLAUDE_SECURESTORAGE_CONFIG_DIR`, `USE_LOCAL_OAUTH`, `USE_STAGING_OAUTH`, `CLAUDE_LOCAL_OAUTH_API_BASE` |
| Code loading into a child the engine starts | Every build | `LD_PRELOAD`, `LD_LIBRARY_PATH`, `LD_AUDIT`, `DYLD_INSERT_LIBRARIES`, `DYLD_LIBRARY_PATH`, `DYLD_FRAMEWORK_PATH`, `BASH_ENV`, `ENV`, `ZDOTDIR`, `NODE_OPTIONS` |

The third group holds nine variables and the fourth holds ten. One further group is pinned as well: the variables that decide where a model request goes, what signs it and what is merged into its body.

Two rules apply across all groups. When sec-default has no policy to read, it counts every variable as pinned, so a person's plugin can set none of them. The `allowModsToOverrideDenyRules` option does not unpin anything.